**How to download a file that a Claude skill created (Python, beta)**

When a skill such as the Anthropic-managed `xlsx` skill produces a spreadsheet, the file is made inside Claude's code execution environment, not on your computer. Getting a local copy takes two moves: extract the `file_id` from the response, then download the file with the Files API (beta `files-api-2025-04-14`).

The Claude Cookbook tutorial "Introduction to Claude Skills" (October 14, 2025) wraps these moves in helpers from `file_utils`, a local module that belongs to the cookbook. Below, `client` is an `Anthropic` client, `excel_response` is the result of a `client.beta.messages.create` call with the `xlsx` skill, and `OUTPUT_DIR` is the notebook's output folder.

```python
from file_utils import (
    download_all_files,
    extract_file_ids,
    get_file_info,
    print_download_summary,
)

file_ids = extract_file_ids(excel_response)
if file_ids:
    results = download_all_files(
        client, excel_response, output_dir=str(OUTPUT_DIR), prefix="budget_"
    )
    print_download_summary(results)
    for file_id in file_ids:
        info = get_file_info(client, file_id)
        if info:
            print(f" Filename: {info['filename']}")
            print(f" Size: {info['size'] / 1024:.1f} KB")
            print(f" Created: {info['created_at']}")
else:
    print("No files found in response")
    for i, content in enumerate(excel_response.content):
        print(f" {i}. {content.type}")
```

1. Call `extract_file_ids` to collect the file IDs, and continue only if it found some.
2. Call `download_all_files`, which saves every file and adds the prefix to each filename. With `"budget_"`, the workbook ends up at `outputs/budget_*.xlsx`.
3. Pass the results to `print_download_summary` for a report of the downloads.
4. Look up each file's metadata with `get_file_info`. Test `if info:` first, then read `filename`, `size` and `created_at`. Dividing `size` by 1024 displays it in KB.
5. If there were no IDs, list the `type` of every content block to see what the response held instead.